# How a self-hosted Claude Managed Agents server reaches a model gateway

A self-hosted Claude Managed Agents server, available by request through an Anthropic account team, sends its model calls to the destination chosen by `inference.provider`. One choice is a model gateway, a service that receives those calls at a URL you configure. The settings under `inference.gateway.*` and `inference.credentials.*` take effect only with `inference.provider: gateway`.

Four of those settings have no default and must be supplied. Each answers a different question.

**Where do calls go?** `inference.gateway.url` (`CMA_INFERENCE__GATEWAY__URL`) holds the address that receives them. For the `bedrock-invoke` and `vertex-raw-predict` formats, the placeholder `{model}` shows the server where to insert the model ID. A `vertex-raw-predict` address has a further rule: its ending must be `/{model}:rawPredict`.

**What shape does a request take?** `inference.gateway.format` (`CMA_INFERENCE__GATEWAY__FORMAT`) names the request format that the gateway accepts. The three values are `bedrock-invoke`, `anthropic-messages`, and `vertex-raw-predict`.

**What are the models called?** `inference.gateway.model_map` pairs every model ID that agents can name with the ID that the gateway expects. Unlike the other three, it has no environment variable, so it lives in the server's YAML settings file, and each value needs quotes.

**Where does the credential come from?** `inference.credentials.supplier` (`CMA_INFERENCE__CREDENTIALS__SUPPLIER`) selects its origin. The value `env` stands for a single long-lived key, `oauth_exchange` stands for short-lived tokens, and `azure` stands for Microsoft Entra ID tokens issued to the server's own Azure identity.

The YAML settings file is `compose.config.yaml` under Docker Compose and the `server.config` value of the server Helm chart on Kubernetes. Credentials themselves never go in it.